**Env var names for workspace ID and region with the Claude Platform on AWS SDK clients?**

They are `ANTHROPIC_AWS_WORKSPACE_ID` and `AWS_REGION`. With both set, the SDK clients for Claude Platform on AWS read the values automatically:

```bash
# Replace these values with your workspace ID and its AWS region
export ANTHROPIC_AWS_WORKSPACE_ID='wrkspc_01AbCdEf23GhIj'
export AWS_REGION='us-west-2'
```

The values above are placeholders. A workspace is bound to a single AWS region, so use the region that your workspace belongs to. If you don't have the ID yet, look under **Workspaces** in the Claude Console or on the Claude Platform on AWS service page in the AWS Console.